With five minutes before her Monday stand-up, sales manager Ingrid asks how her team did last week and whether it produced any meetings. The manager-report skill in the Common Room plugin sets out how Claude presents the answer.

Claude leads with one sentence a manager can act on, such as "Two of your eight reps sent nothing to sequences last week.", and then gives the table. It states the window, the time zone and which teams are covered. It says what a metric counts when that matters, for example "sends count attempts, successful or not". For trends it offers a chart, as a chart or doc artifact if the client supports one.

The meetings half of Ingrid's question goes elsewhere. Activity isn't an outcome, so the skill hands questions about pipeline or meetings off to the roi-attribution skill.